The Spark plugin, which connects Claude to a user's inbox, distinguishes two kinds of access beyond reading. Write access covers drafting, triage and contact management. Send access covers sending drafts and managing calendar events. Neither applies automatically across a user's mail, because both write access and send access are available only where the user has enabled them.